**Decision guide: is this NDA RED under triage-nda?**

In the legal plugin of Anthropic's knowledge-work-plugins repository, the triage-nda skill has Claude classify a non-disclosure agreement (NDA) as RED, meaning significant issues, when any one of the conditions below is present. A single yes is enough.

*Structure*
- Is the NDA unilateral when mutual is required, or does it run in the wrong direction for the relationship?
- Is the document not actually an NDA, because it contains substantive commercial terms, exclusivity or other obligations beyond confidentiality?

*Scope of confidentiality*
- Are critical carveouts (exclusions from confidentiality) missing, especially independent development or legal compulsion?
- Is the definition so overbroad that it could capture public information or independently developed materials?
- Is the term unreasonable, at 10+ years or perpetual without trade secret justification?

*Embedded restrictions and rights*
- Does it embed non-solicitation or non-compete provisions?
- Does it have exclusivity or standstill provisions without appropriate business context?
- Is there a broad residuals clause that effectively creates a license to use confidential information?
- Is an IP assignment or license grant hidden in it?
- Does it give audit rights without reasonable scope or notice requirements?

*Disputes*
- Does it set liquidated damages or penalty provisions?
- Does it combine a highly unfavorable jurisdiction with mandatory arbitration?

If any answer is yes, the routing is full legal review and the instruction is "Do not sign." Three outcomes remain open: negotiating the NDA, countering with the organization's standard form NDA, or rejecting it. The skill's analysis is not legal advice and should be reviewed by qualified legal professionals before anyone relies on it.